**Sample triage output of the vulnerability detection agent**

The triage step in the Claude Cookbook vulnerability detection agent (Python Claude Agent SDK, April 22, 2026) produced a table in its sample run on `claude-opus-4-7`. Each row gave a finding's id, verdict, cited lines, matching threat, severity and notes. The target was `canary.c`, a small C file with planted bugs. F-01 (lines 8-9), F-02 (lines 15-16) and F-03 (lines 22-27) were all marked real and Critical. After the table came a duplicates check by root cause, which found nothing to collapse, and a coverage check against the threat model.